Once a runner logs a sore knee, a marathon-coaching app glues "no hill workouts this week" onto the front of every chat message for the rest of the conversation. The workaround is repetitive and mixes the app's rules with the runner's words.

One `system.message` event in Claude Managed Agents does the job. It appends system-level context to the session, and its content applies to the accompanying turn and all subsequent turns, so the app sends the restriction a single time to `POST /v1/sessions/{id}/events`. Revised constraints are one intended use. The others are a different persona, such as a gentler recovery coach, and context fetched at runtime, such as the runner's timezone.

The agent's `system` prompt remains in place. The primary model must support the event: the app's Claude Haiku 5.5 does, while Claude Sonnet 5 does not.